Minimum cacheable prompt lengths above 512 tokens come in three tiers in Claude prompt caching:

- 1,024 tokens: Claude Opus 4.8, Claude Opus 4.1, Claude Sonnet 5 and Claude Sonnet 4.6
- 2,048 tokens: Claude Mythos Preview and Claude Opus 4.7
- 4,096 tokens: Claude Opus 4.6, Claude Opus 4.5 and Claude Haiku 4.5

Each figure is the shortest prompt that the model caches. On Anthropic-operated platforms, including the Claude API, Claude Opus 4.5 is deprecated and Claude Opus 4.1 is retired.